Producing a brand-new Word document under Claude's docx skill ends with a call to `Packer.toBuffer()`, which exports the .docx file. Before that, Claude writes a JavaScript/TypeScript file built from the Document, Paragraph and TextRun components. Earlier still comes a mandatory read of the skill's `docx-js.md` file, ~500 lines, from start to finish with no range limits. The tool behind this from-scratch workflow, as shown in Anthropic's guide "How to create Skills," is docx-js, which creates Word documents using JavaScript/TypeScript.